**I always took -32601 to mean I'd misspelled a method name. I've checked the spelling three times and my MCP server still returns it. Why?**

A misspelling is only one of the causes. In the Model Context Protocol (MCP) specification version 2026-07-28, JSON-RPC code -32601 is `MethodNotFoundError`, and it means the requested method does not exist or is not available. A server returns it whenever a client invokes a method that the server does not implement. That covers two situations: a method name that is genuinely unknown, and a real method gated behind a server capability the server did not advertise. With a correct name, the second case is the one to investigate, so compare the method you're calling against the capabilities that server advertised.